**Someone on our admin team turned JIT provisioning on or off for our Claude org. Is there any record of that?**

Yes, if you're on Claude Enterprise, the only plan with audit logs. The event to look for is `org_jit_toggled`, which is written when JIT (just-in-time) provisioning is toggled for the organization. Check its `event_info` column for `jit_provisioning_enabled`, which tells you whether the feature is enabled. The `actor_info` column holds information on who acted, when that's available, and `created_at` shows when the log was written. This event has no entity type, and it was added on 2024-09-04. An Owner or Primary Owner can export the logs, which cover the past 180 days.